Priya runs a small consultancy and also has a stake in a second venture. On a single Monday she has to size up a client's project, draft the pitch, check her code for security holes, and get a newsletter out. She wonders whether anyone has used one AI tool for that whole spread of work.

A session at Code w/ Claude 2026 addresses her question. Its title is "Running every layer of two businesses with Claude Code", and its subject is Claude Code applied across every function of two businesses. The functions it names are scoping, proposals, agentic products, security scans, newsletters, market research and pushing code to production. Her Monday tasks all appear there: sizing the project is scoping, the pitch is a proposal, and security scans and newsletters are listed by name. The list runs from client-facing writing through to shipping software.